**Q: "Reduce hallucination" and "cross-check information" are both on my guardrail list for a Claude support bot. Aren't those duplicates?**

They are two separate guardrails with different reference points. Reducing hallucination means implementing fact-checking mechanisms and citations so that responses are grounded in the information you provided. Cross-checking means verifying that the agent's responses align with your company's policies and known facts.

Take a car insurance bot that explains a coverage option. The first guardrail ties its explanation to the material it was given, and the second confirms that the reply matches company policy and known facts. Implement both. For the citations part, Anthropic's cookbook has a recipe at https://platform.claude.com/cookbook/misc-using-citations.